**Telling a deliberate access value from a borrowed one**

An audit of organization-owned Claude Enterprise plugins may need to separate values set on the plugin from values taken from its marketplace. A plugin lacking its own organization-wide installation setting, a fresh Plugins API creation for example, uses the marketplace default and falls to `not_available` when there is no default. It leaves the default when an organization-wide value is set and returns when that setting is removed. The marker for a value coming from the marketplace default is `organization_installation_preference_inherited: true`.